**Bash permission prompt for `rm -r`**

The Bash permission prompt in Claude Code, which asks before a shell command runs, was improved in version 2.1.353 (December 18, 2026). For an `rm -r` on its own with a relative path, it began showing the folder that the command runs in. This command qualifies:

```
rm -rf build
```